**Passphrase-protected `ssh` keys on slow Windows machines**

An SSH agent became necessary for `ssh` keys with a passphrase on certain Windows PCs running Claude Code 2.1.348, dated December 15, 2026. The machines affected were some slow ones where starting Git Bash takes more than 10 seconds. The requirement accompanied an improvement in that release: faster Bash commands on those same PCs.